**Q: On older Claude models I set `budget_tokens` to control reasoning. How do I turn thinking on and size it for Claude Opus 5.6?**

There is nothing to turn on, because Claude Opus 5.6 has adaptive thinking always on. What you remember is extended thinking, the manual `budget_tokens` mode found on earlier models. Adaptive thinking works differently: the model decides how much to think, and you steer that decision with the effort parameter. Effort is how you control thinking depth on Opus 5.6. If you leave it unset on the Claude API, it defaults to `medium`.